What should a developer build first when connecting a Claude chatbot to a company's support workflow? The goal at that stage is an HTTP service that could receive a customer's message, such as a question about car insurance, and answer with the complete Assistant response from Claude. Flask can be used to wrap the code this way, and so can FastAPI; both are examples, and neither is mandatory. The piece that results is the API wrapper, step one of the integration.